**I typed my geometry estimate in by hand and never opened Fusion. I assume the integrity result should be `not_applicable`?**

Yes. In the geometry estimate contract of the claude-for-manufacturing plugin, `document_integrity` records whether unrequested geometry got into the CAD document, and its required `result` takes one of four values: `clean`, `foreign_geometry`, `not_checked` or `not_applicable`. The last is allowed only where no CAD document was opened, which means a `hand_entered` estimate like yours or a STEP file read as text. You also have to fill in `detail`. That field says what was found or why it could not be checked, and it is required whenever `result` is anything other than `clean`.